**Security review time. How many IAM roles are involved in Claude Managed Agents on Amazon Bedrock, and where do I find what each must be allowed to do?**

Plan permissions for two roles. One is the role whose credentials sign your requests to Amazon Bedrock. The other is the session's role, meaning the IAM role that an agent's session runs as, which comes from the agent's `execution_identity` unless the session names another role.

These roles need different permissions, so a policy written for the signing role is not the right policy for the session's role. Claude Managed Agents, in beta on Amazon Bedrock, also has its own `bedrock:` IAM actions. AWS's guide to Claude Managed Agents lists the permissions for both roles.